**I built a small MCP SDK for one narrow use case. I have no stable release and can't promise updates on any schedule. Is there a place for it in the tier system?**

Tier 3, called "Experimental", fits that description. Under SEP-1730, the Model Context Protocol (MCP) proposal created on 2025-10-29, a Tier 3 SDK gives no guarantee of feature completeness, does not need a stable release, and makes no timeline commitments for updates. It may concentrate on specific use cases or on experimental features.

Tier 3 can also be permanent, since the proposal calls it suitable for niche implementations that may remain there. People who adopt a Tier 3 SDK should know that none of those guarantees come with it.